A Python service that tags podcast transcripts is moving from Claude Models on Google Cloud (Anthropic managed) to Claude Models on Google Cloud (Google managed), and its developer fears rewriting every call. The core change is the import and the client. Today's code is:

```python
from anthropic import AnthropicGoogleCloud

client = AnthropicGoogleCloud()
```

After `pip install -U "anthropic[vertex]"`, it becomes:

```python
from anthropic import AnthropicVertex

client = AnthropicVertex(project_id="MY_PROJECT_ID", region="global")
```

The new client takes a project ID, which replaces `MY_PROJECT_ID`, and a region; `"global"` selects the global endpoint. Messages API calls made with the client stay as they are, with two exceptions: IDs of models earlier than Claude 4.6 change, and some features aren't supported on the Google-managed offering. Any cURL smoke tests need more work, because a cURL request needs a new URL, new headers, and a new body.